**I'm new to Zoom Rivet and copied a sample exactly as written. That should be enough for it to run on my machine, shouldn't it?**

Not necessarily. The Rivet troubleshooting guide in the Zoom plugin of Anthropic's knowledge-work-plugins repository has an entry, "Sample parity mismatches", for cases where following a sample exactly still fails in your environment. It suggests three checks. Normalize the env key names to your project's standard. Reconcile the assumptions in the sample's README with the current TypeDoc signatures. Finally, verify that the module's auth type is aligned, since it may be Client Credentials, User OAuth or S2S.